No cache bypass, no response inclusion and no dynamic filtering (code-based trimming of fetched content): that is the state of Claude's web fetch tool on one of the two hosting types in Microsoft Foundry. Deployments that Anthropic hosts are free of the limit and can use any web fetch version. Deployments hosted on Azure are the restricted ones, and their single supported version is `web_fetch_20250910`, written in Python as:

```python
tools=[{"type": "web_fetch_20250910", "name": "web_fetch"}]
```